**Do I have to write the proxy myself?**

*I'm sold on putting a proxy in front of our Claude Code agents, but I'd love not to build one over the weekend. What already exists?*

Building your own is an option, and so is adopting an existing proxy for a Claude Code or Agent SDK deployment. Four candidates cover different needs:

- **Envoy Proxy** is a production-grade proxy whose `credential_injector` filter adds auth headers.
- **mitmproxy** is a TLS-terminating proxy for inspecting and modifying HTTPS traffic.
- **Squid** is a caching proxy with access control lists.
- **LiteLLM** is an LLM gateway with credential injection and rate limiting.

If you need to look inside HTTPS requests, mitmproxy is the one described for that job, while LiteLLM is the one that lists rate limiting.